Your workspaces have moved off a customer-owned storage bucket, yet a failure notice about that bucket lands on your webhook endpoint. That can happen on the Claude API, because Anthropic keeps running its daily check on buckets that workspaces have stopped using. The status for such a bucket is `draining`. Provided your organization has organization webhooks (beta) turned on, a failed check on it can produce `external_storage.failed`, and a pass after that can produce `external_storage.recovered`.